An operations lead at an international NGO is writing a job description. The organization is about to give staff an AI assistant, and someone has to own it day to day. What should that person do?

Prosper Global, a humanitarian organization with more than 200 programs, offers one model in Anthropic's "Claude for Nonprofits" Q&A. There the job belongs to Nayid Orozco, AI Solutions and Delivery Manager, who works in the Technology for Development group and is responsible for the Claude deployment. The role has three parts that the operations lead can copy into the draft. Orozco administers the Claude Enterprise workspace. Orozco sets the guidelines that govern what data can be used. And Orozco serves as a link between the teams using Claude and the organization's legal and data protection colleagues.